Anthropic's guide "Zero Trust for AI agents" says the techniques used for input sanitization also apply to output filtering, though the two have different objectives. Input sanitization protects agents from malicious actors, while output filtering is typically used to prevent data loss. The guide notes an advantage on the output side: an organization knows the data it owns and processes, which puts it in the best position to develop patterns that match that data.